A brother and sister in Chennai live in different flats, and each has electricity and broadband accounts. The sister recommends a bill checker that she uses in Claude. Her brother asks how he would log in, and whether her bills would turn up next to his.

The tool is MyBills AI, a plugin in the Claude marketplace that checks household bills in India. Its users sign in with their own mobile number, and each person sees only their own bills. The brother would therefore sign in with his number, while his sister continues with hers. What appears for him would be his own bills, and what appears for her would be hers.